**Worked example: removing a Plugin installation setting for one RBAC Group**

Suppose an organization owns a Plugin and wants to remove the installation setting that the Plugin has for one RBAC Group. In the Claude API, installation settings state which members an organization-owned Plugin is for. They are managed through the Installation Settings resource, whose list, set and remove endpoints all sit under `/v1/organizations/plugins/{plugin_id}/installation_settings`. This task uses two of the three.

A first step is to look at what exists. List Plugin Installation Settings returns the Plugin's installation settings, starting with the one created most recently:

```
GET /v1/organizations/plugins/{plugin_id}/installation_settings
```

The removal itself goes through Remove Plugin Installation Setting. Its method is `DELETE`, and its path extends the base path with a `{target}` segment:

```
DELETE /v1/organizations/plugins/{plugin_id}/installation_settings/{target}
```

What this call removes is the organization-owned Plugin's own installation setting. In this example that is the setting for one RBAC Group. The same endpoint also serves the other scope: it can remove the Plugin's own installation setting for the whole organization. Calling the `GET` endpoint again afterward lists the Plugin's installation settings once more, in the same newest-first order.